Snowflake, BigQuery, Redshift, Databricks, Postgres, MySQL and DuckDB are the systems that one specialized CLI agent for dbt and warehouse work is said to reach. That agent is altimate-code, and the claim of connectivity to all seven comes from the Claude marketplace listing for Altimate Code, the plugin that hands dbt and warehouse tasks over to it.